Priya runs IT for a design agency. Every Monday she emails new hires a settings file for Claude Desktop, hand-edited with each person's gateway credential. She wants the app to work out who is using it and fetch the right settings itself.

A bootstrap server does that. It is an HTTPS endpoint that the organization hosts itself. It authenticates each user against the organization's identity provider and returns that user's managed configuration as JSON. Priya puts the endpoint's address, `bootstrapUrl`, on each device. At launch, Claude Desktop calls the endpoint, and her server looks up the caller and answers with that person's configuration. The response can carry inference credentials, so the server has to check that each caller is entitled to a configuration as well as signed in.